A travel site generated hotel blurbs through a bulk Claude job. When the developer saved each outcome, the database filled with printed Python objects instead of readable paragraphs. He needs only the words.

In the Message Batches API, which handles Messages API requests asynchronously, a result of type `"succeeded"` keeps Claude's message at `result.result.message`. That message's `content` is a list of blocks, each with a `type`, and the prose sits in a block of type `"text"`. With the Python SDK:

```python
for result in client.messages.batches.results(message_batch.id):
    if result.result.type == "succeeded":
        msg = result.result.message
        text = next((b.text for b in msg.content if b.type == "text"), "")
        print(f"[{result.custom_id}] {text[:100]}")
```

The `next(...)` expression returns the first text block's text, skipping other block types, and falls back to an empty string when there is none. He stores `text` under the hotel's `custom_id`.